**Q: My understanding is that SlidesGPT for Claude just spits out a finished deck with a fixed look and that's the end of it. Is that right?**

No, the SlidesGPT listing in the Claude marketplace describes more control than that. Among the available features, it names generating a structure and outline for a presentation, choosing layouts and themes, and refining slide content in a chat-based conversation. So by the listing's account, the appearance of the slides is something you can choose through layouts and themes, and the content on the slides can be revised by talking it over in chat. The structure and outline feature covers how the presentation is organized.